Seth Hain, SVP of R&D at the healthcare technology company Epic, put leaders' own use of AI first when Anthropic's Jonathan Dahlberg asked what he would tell enterprise leaders who are just getting started. "Leaders need to be spending time in it," Hain said at "The Briefing: Enterprise Agents." He added that if they are not, it needs to change right now, and that this covers their personal lives as well as their work.